**Q: I believe Claude's Zoho Show plugin has separate tools for merging and unmerging table cells. Am I remembering that right, and what else exists for tables?**

You remember correctly. Merge and unmerge are two of the eight tools in the Zoho Show plugin for Claude that share the prefix `createSdkPresentationSlideTable`. The full set is:

- `createSdkPresentationSlideTableDeletecolumns`
- `createSdkPresentationSlideTableDeleterows`
- `createSdkPresentationSlideTableEditcelltext`
- `createSdkPresentationSlideTableInsertcolumns`
- `createSdkPresentationSlideTableInsertrows`
- `createSdkPresentationSlideTableMergecells`
- `createSdkPresentationSlideTableSetcelltext`
- `createSdkPresentationSlideTableUnmergecells`

By name, rows and columns each get an insert tool and a delete tool, and cell text gets both an edit tool and a set tool. Note the casing: the final part has only its first letter capitalized, as in `Mergecells`.